A translation service runs two Anthropic organizations: an internal one, and one through which its clients' requests flow. An administrator preparing encryption key instructions for a client has both open and is unsure which ID to paste, and whether to include the leading characters.

Under Enterprise Frontier Safeguards (EFS) on Claude Platform, a customer's key is tied to the platform company by an organization ID, which fills the `<ORGANIZATION_UUID>` placeholder in the instructions. The correct ID belongs to the organization that carries the customers' traffic. The internal organization's ID is the wrong one. The administrator finds the value on the Claude Console's organization settings page, at https://platform.claude.com/settings/organization, and copies only the UUID, dropping the `org_` prefix. That same UUID goes everywhere the placeholder appears.